**Does the choice of AWS or Google Cloud offering affect JSON schema responses?**

On AWS, Claude can return schema-conforming JSON through Amazon Bedrock, its bedrock-runtime variant, or Claude Platform on AWS. On Google Cloud, the Anthropic managed and the Google managed versions of Claude Models both offer it. Microsoft Foundry and the Claude API do as well. The feature is structured outputs, and its status is stable in every one of these places.